The competitive-brief skill in Anthropic's marketing plugin has Claude close with an offer once the competitive brief is delivered. The question begins "Would you like me to:" and lists four options: "Create a battlecard for your sales team based on this analysis?", "Draft messaging that exploits the positioning gaps identified?", "Dive deeper into any specific competitor?" and "Set up a competitive monitoring plan?" A battlecard, in this skill, is a one-page reference for sales and marketing teams.